**Getting rid of a hook in Claude Code, and when the change applies**

If you no longer want a hook that one of your Claude Code settings files defines, edit that file and take the hook's entry out. Hooks are the commands, endpoints or prompts that Claude Code triggers on session events. Changes you make by hand to hooks in settings files are usually detected without further action on your part. The mechanism that normally notices them is Claude Code's file watcher.